`pip install anthropic` puts the base package of the Anthropic Python SDK, Anthropic's client library for the Claude API, into the active environment. The interpreter in that environment has to be Python 3.10 or a later release, since 3.10 is the minimum version the SDK supports.

```bash
pip install anthropic
```

Optional add-ons called extras, such as `bedrock` or `aiohttp`, are requested by naming them in brackets after the package name.